Lawyer-in-the-loop planning is one of Anthropic's suggestions for legal teams adopting Claude. A team works out three things: how a lawyer will stay involved in the work, how Claude's output will be verified against primary sources, and how the team's AI use will be documented. With a lawyer visibly directing the work, Claude's output is the attorney's draft and not a substitute for advice. Anthropic presents this as a point to consider and not as legal advice.